**DataRobot Agent Skills (plugin)**

DataRobot Agent Skills is a plugin in the Claude marketplace, listed at claude.com/marketplace/plugins/datarobot-agent-skills. It provides DataRobot skills for AI/ML workflows. The listing names nine areas that the plugin covers: model training, deployment, predictions, feature engineering, monitoring, explainability, data preparation, App Framework CI/CD, and external agent monitoring. The page offers an "Add to Claude" link.